The product manager of a sports-statistics platform wants to offer approved clients a second arrangement alongside the existing one. Her developer assumes that this means a new approval flag on each client and the same workspace as before.

The assumption is backwards on both counts. On Claude Platform, a platform can give an eligible end customer zero data retention (ZDR) instead of Enterprise Frontier Safeguards (EFS). ZDR uses the same mark as EFS, the mark being the platform's statement on the customer's user profile that the customer is eligible. What ZDR has of its own is its terms and its workspace, so the developer sets those up and then marks the eligible client.

One case runs differently. If the platform's customers apply to Anthropic directly, the platform follows a separate process in which end customers apply for zero data retention themselves.